The advisor tool, which Anthropic launched in beta on the Claude Platform on April 9, 2026 so that an executor model can consult an advisor model, has built-in cost controls. Its `max_uses` parameter caps advisor calls per request. Advisor tokens are also reported separately in the usage block, which lets developers track spend per tier. This tool entry from Anthropic's example sets the cap at three:

```python
{
    "type": "advisor_20260301",
    "name": "advisor",
    "model": "claude-opus-4-6",
    "max_uses": 3,
}
```